Hana imports ceramics and receives product catalogs from a supplier in a language her shop staff can't read. Pasting the text into a translator loses the link between captions, tables and photos. Her saved PDFs have also piled up with no order to them.

The PDF.net plugin for Claude covers both problems. Its listing in the Claude marketplace says it can "Translate full documents while keeping the layout," so the whole catalog is translated and its arrangement on the page is kept. The plugin also organizes the user's pdf.net library, the files kept with pdf.net, into folders. Hana can ask in the chat for a translation of a catalog, then ask for folders, one per supplier for example, to sort her library.